**Parsing a Claude batch results file**

Code that reads Message Batches API output can parse it line by line, since every line is a complete JSON object for one request. Whichever API version the batch-creating request used is the version the results follow. Each object pairs a `custom_id` with a `result`. This one-object-per-line format is `.jsonl`, and a full line looks like this:

```jsonl
{"custom_id":"my-first-request","result":{"type":"succeeded","message":{"id":"msg_01FqfsLoHwgeFbguDgpz48m7","type":"message","role":"assistant","model":"claude-opus-5-6","content":[{"type":"text","text":"Hello! How can I assist you today? Feel free to ask me any questions or let me know if there's anything you'd like to chat about."}],"stop_reason":"end_turn","stop_sequence":null,"usage":{"input_tokens":10,"output_tokens":34}}}}
```